A feature of Zoom's Electron Meeting SDK may be unavailable depending on platform, account or meeting context, since several module docs carry "not supported" notes tied to those conditions. An app can handle this by checking capability at runtime before it uses a feature and by failing gracefully. That is the action recommended by "Deprecated and Contradictions", the Electron Meeting SDK troubleshooting page in the Zoom plugin for Claude.